**`computer_20251124` and built-in classifiers**

`computer_20251124` is the tool type of Claude's official computer use tool. When a developer uses it via the API, prompt injection classifiers run automatically on every request. Anthropic's May 2026 best-practices article says the protection is on by default and needs no configuration. The classifiers operate in parallel with the main model inference, adding approximately zero additional latency and no additional cost.

```python
# Classifiers run automatically when using the official CU tool — no extra config needed
tools = [
    {
        "type": "computer_20251124",
        "name": "computer",
        "display_width_px": 1280,
        "display_height_px": 720,
    }
]
```